"Class not found" stops the deploy of a home-renovation estimator built on Claude. Its developer wanted the Anthropic PHP SDK to retry declined requests on a backup model, and guessed the import paths by looking near `Anthropic\Core\Exceptions` and `Anthropic\Messages`.

Both client-side refusal fallback classes share one namespace, `Anthropic\Lib\Middleware`:

```php
use Anthropic\Lib\Middleware\RefusalFallbackMiddleware;
use Anthropic\Lib\Middleware\BetaFallbackState;

$middleware = new RefusalFallbackMiddleware([['model' => 'claude-opus-4-8']]);
$state = new BetaFallbackState();
```

`RefusalFallbackMiddleware` goes to the client as `requestOptions: ['middleware' => [$middleware]]`, using the provider's own model ID, and makes the SDK retry refused `->beta->messages` calls. `BetaFallbackState` is created once per conversation and passed as `requestOptions: ['fallbackState' => $state]`.

The pair is meant for providers without server-side fallback support. With `MantleClient` (Amazon Bedrock) or `Foundry\Client` (Microsoft Foundry), the developer writes the retry instead.